"Is this only for the bioinformatics people?" a lab manager asks while choosing training for a mixed team. The group includes two technicians who work at the bench all day, one researcher who writes analysis code, and a physician who runs clinical studies. Three of them have never used an AI tool.

All four belong to the intended audience of AI Fluency for Scientists (beta), a Claude Academy course. It is made for working scientists in the life sciences, whether their work is bench, computational or clinical. No AI experience is needed, so the newcomers can take it without preparation. The manager can send the same course to everyone, with the note that it has 40 lessons, runs about 3 hours, and has most of its exercises done hands-on in Claude.